Computer use in Claude Desktop requires macOS 14 or later on a Mac. Version v2.19675.0, dated 2026-10-01, removed the feature on macOS 13 and earlier, where the screenshots that it depends on could never be taken. The same release changed the Computer use section in Settings so that it stays visible when the feature is unavailable and explains the reason.